**Merge order for `managed-settings.json` and `managed-settings.d/`**

`managed-settings.json` is the first file Claude Code merges when it builds an organization's file-based managed policy. After it come all the `*.json` files in the neighboring `managed-settings.d/` directory, taken in alphabetical order. Because the file name sets the position, numeric prefixes control the sequence: `10-telemetry.json` merges before `20-security.json`. Two kinds of file in that directory are ignored altogether: hidden files, and files whose names don't end in `.json`.